# Troubleshooting Claude Code: `401 Invalid authentication credentials`

**Symptom**

```text
Please run /login · API Error: 401 Invalid authentication credentials
```

**Meaning**

The Claude API recognized the format of the credential that Claude Code sent, but it rejected the account or organization behind that credential. Anthropic returns this message when a credential was recently revoked, when an organization was disabled or removed your access, or when the account was deactivated. An expired token is not the cause.

**Diagnosis**

Run `/status` at the Claude Code prompt before changing anything. The rejected credential can be your saved login or an approved `ANTHROPIC_API_KEY` environment variable, and the two need different fixes.

**Case 1: `/status` shows an `API key` row that isn't marked as not in use**

An approved `ANTHROPIC_API_KEY` is the active credential. It takes precedence over your login, so running `/login` doesn't replace it, despite the wording of the error. Either rotate the key in the Claude Console or remove the variable to fall back to your subscription:

```bash
unset ANTHROPIC_API_KEY
```

In PowerShell, the equivalent is:

```powershell
Remove-Item Env:ANTHROPIC_API_KEY
```

**Case 2: `/status` shows only your login**

Run `/login` once. If the credential was revoked, the fresh login replaces it. If the same message returns for the same login account, the account or organization is no longer active. Check the account and organization that `/status` reports, then ask your organization admin to restore access.

**Exception**

When `ANTHROPIC_BASE_URL` points at an LLM gateway, the text after `401` comes from the gateway, so the credential to fix is the one that the gateway expects.